Which pip extra adds Microsoft Foundry to the Anthropic Python SDK? None is required. An extra is an optional add-on named in brackets, as in `pip install "anthropic[vertex]"` for Claude Models on Google Cloud (Google managed). Foundry needs no such suffix, because its integration comes with the base package. Running `pip install anthropic` gives a Python project the SDK together with its Microsoft Foundry support.